**I'm not piping or redirecting anything, just running `claude rc` in a tiny split pane, and I still get "Error: Workspace not trusted." Why won't it ask me?**

The pane size is the likely cause. `claude rc` is the alias for `claude remote-control`, which starts Claude Code's Remote Control server mode. In a directory you haven't trusted, it needs room to display what trusting the directory would turn on.

Two variants of the error, both beginning with `Error: Workspace not trusted.`, cover terminal problems. One appears when the terminal is too small to show that information, and the other appears when the terminal didn't report its size.

Make the window larger, or move to a normal terminal window, and then run `claude rc` again.